**Q: I just set up the corporate-legal plugin from Anthropic's claude-for-legal repository. My understanding is that the skill for passing contracts to Luminance only applies if I ask for Luminance by name. Have I got that right?**

No, naming the tool is only one of its triggers. The ai-tool-handoff skill is meant to be used when you say "send to Luminance", but also when you say "bulk review" or "AI extraction", and neither of those phrases mentions a vendor. There is a further trigger that involves no phrase from you: the skill also applies when diligence-issue-extraction, which handles the diligence review, hits a high-volume category of documents. The skill covers Kira and similar bulk-review tools as well as Luminance.